**Briefing: Meta Ads Skills - Automations.app**

*What it is.* Meta Ads Skills - Automations.app is a plugin in the Claude marketplace. It bundles twelve AI agent skills, each a named unit aimed at a particular job, and all twelve concern cross-platform Meta advertising.

*Who makes it.* The developer is Automations.app. The plugin's developer tier is Verified, a label given to plugins from developers whose identity Anthropic has verified.

*Where it is filed.* The marketplace lists the plugin under two categories, Marketing and APIs.

*A skill for setting up a campaign.* `meta-ads-campaign-planning` plans a campaign in Meta Ads Manager that spans Facebook and Instagram. The plan is aligned to three things: one objective, a conversion location, and a business outcome that can be measured.

*A skill for reading performance.* `meta-ads-cross-platform-reporting` builds a Meta performance scorecard for Facebook and Instagram. The plugin's listing names three properties of that scorecard: stable metrics, breakouts, and freshness.

*How those two skills relate.* Both treat Facebook and Instagram together, which matches the plugin's description of itself as cross-platform. They differ in what they produce. The planning skill yields a campaign plan tied to a measurable outcome, and the reporting skill yields a scorecard of performance on the same two platforms.